# Old reasoning goes, new reasoning stays

After code alters earlier content in a conversation with `claude-haiku-5-5`, the thinking blocks that fail preserved thinking's prefix check need not block the conversation. The Claude API can discard them and answer anyway, and it carries forward on later requests the thinking generated after the alteration. Each discarded block appears in an array named `input_transformations`. The trade-off is possibly higher cost, along with possible effects on latency and output quality. You get this behavior by sending `"drop_block"` as `thinking.block_binding.prefix_mismatch_behavior`, together with the beta header `thinking-binding-controls-2026-08-01`.